**Q: I never told it what my ideal customer looks like. Does lead-triage fall back to assuming small companies in any industry?**

A: It does. In the lead-triage skill of Anthropic's small-business plugin, the company fit dimension compares a lead's industry and employee count with the owner's ideal customer profile (ICP), the description of the businesses the owner most wants to sell to. The default ICP is any industry and 1–50 employees.

Where the values come from matters too. The skill tells Claude to read industry and employee count from the company associated with the lead in HubSpot, not from the contact record.